**Two questions at the edge of a Claude Tag connection**

Which hosts may receive a credential? In Claude Tag, the admin answers that on the connection in Claude, through the allowed websites setting. Which networks may reach the service at all? The organization's own team settles that on the service itself, with its IP allowlist. One control faces outward from Claude and the other faces inward at the service, so together they cover both sides of a single boundary.